**"Context engineering: memory, compaction, and tool clearing": prerequisites**

This Claude Cookbook notebook (published March 20, 2026) was run with `claude-sonnet-4-6` and version 0.84.0 of the `anthropic` Python SDK. It requires an API key set as `ANTHROPIC_API_KEY` in the environment or a `.env` file, Python 3.11+ with `anthropic`, `python-dotenv` and `matplotlib`, and `research_corpus.py` alongside the notebook. When running from the cookbooks repo, the working directory must be `tool_use/context_engineering`.

The `.env` file:

```
ANTHROPIC_API_KEY=your-key-here
```

The install cell:

```
%%capture
%pip install anthropic python-dotenv matplotlib
```